A graduate student is adapting the computer-use-best-practices project from Anthropic's claude-quickstarts repository for an experiment. He wants to read the wording the agent is prompted with, see every adjustable setting, and change a few values for his own runs.

Two top-level files cover this. `constants.py` holds the `Config` dataclass, which defines the settings, along with `cfg`, the instance of it that the code refers to in names such as `cfg.image_prune_strategy`. The same file contains the prompts and the derived sets. `config.example.toml` is a template for `CU_CONFIG` overrides, so it serves as the starting point for his own values.

His path is to read `constants.py` for the prompts and the available fields, then work from `config.example.toml` when writing overrides.